A user on a Claude Enterprise plan may be asked to fill in extra values while creating a project. This happens when the organization tracks spend by cost code and has made project tags mandatory; every required tag then needs a value. Nothing sensitive belongs in a project tag, because everyone in the organization can see each tag's name and its value.